A law librarian is asked by a partner whether anyone has built a Claude skill for a particular kind of legal task. She needs to see what exists and read a candidate in full before anyone installs it.

With the Legal Builder Hub plugin, the registry-browser skill does the searching. It looks through watched registries, the registries the hub follows, for community legal skills and shows the matches along with their descriptions. It also offers to show a skill's full SKILL.md file before install, so she can read more than the short description. She can trigger it by saying "browse" or "search skills", scan the matches, and accept the offer to view the SKILL.md for any that look relevant.